Spec-ID rules, also called specific lot disposal, are a TRES Finance feature covered by the tres-cost-basis skill in the TRES Finance plugin for Claude Code. They let the user specify exactly which acquisition lot to use when disposing of an asset. For the specific transactions they cover, the rules override the default cost basis strategy, such as FIFO (first-in, first-out).